**Q: My Cowork task says "Nothing new from Claude for 2 minutes" and the number keeps climbing. Is it waiting on me?**

A different message appears when the task is waiting on you. In third-party deployments, Claude Desktop v4.23118.0 (2026-11-05) changed the line in Cowork and Chat that shows what Claude is doing. It reads "Needs your input" while a task waits for you. It reads "Nothing new from Claude for 2 minutes", counting up, once Claude has sent nothing for two minutes while no tool is running. The line you see reports how long Claude has been silent.